Live cryptocurrency market data can be brought into Claude through an entry in the Claude marketplace on claude.com. That entry covers four kinds of information: current crypto prices, charts, trends and rankings of market sectors. All four are powered by CoinGecko, and the entry takes its name from that provider: it is the CoinGecko connector.